# Moving AWS files out of `~/.aws` for SSH sessions

A folder like `~/corp-aws` can hold the AWS `config` and `credentials` files for Claude Desktop SSH remote sessions on Amazon Bedrock. It has to sit under the user's home directory, which can't itself be the chosen folder. One setting covers the SSH host and the user's device alike, so the files move on both. If `inferenceBedrockProfile` is unset while such a folder is in use, the Claude Code engine takes the profile named `default`. The key that selects the folder is `inferenceBedrockAwsDir`.